**Q: We've managed Claude Desktop 3P with MDM profiles so far. Does the Enterprise Admin Console have its own set of options to learn, and where do I find them?**

Apart from its limitations, the console sets the same configuration keys as MDM and bootstrap delivery. You manage them in a browser, and Anthropic hosts the configuration. Sign in at claude.ai, switch to the organization for your deployment, and go to **Organization settings > Desktop 3P**, which has seven pages:

- **Connection**
- **Capabilities**
- **Connectors**
- **Telemetry & updates**
- **Limits**
- **Appearance**
- **Plugins**

Start with **Connection**, because you can save the other pages only after you save a connection.